# How to work with code execution features in the Claude API Java SDK

Agent Skills, programmatic tool calling and generated files all involve code execution. In the Java SDK for the Claude API, all three are non-beta, so requests go through `client.messages()`.

## Run an Agent Skill

Build the request from three types: `ContainerParams`, `SkillParams` and `CodeExecutionTool20260521`. Once you hold the id of the file that the skill produced, fetch it:

```java
client.files().download(fileId)
```

## Find the ids of generated files

File ids are nested inside the content blocks of the response. With `block` standing for one content block and `r` for the tool result obtained from it, walk down in this order:

1. Call `block.bashCodeExecutionToolResult()`.
2. On the result, call `r.content().bashCodeExecutionResultBlock()`.
3. Call `.content()` on that block.
4. Read `.fileId()` from each item.

Inspect `block.codeExecutionToolResult()` too, in addition to the bash variant.

## Let executed code call your tool

Programmatic tool calling means that code execution is a permitted caller of a tool you define. Its types are `CodeExecutionTool20260120`, `Tool` and `ContentBlockParam`. Note the date suffix: this feature uses the `20260120` class, while Agent Skills use `20260521`.

On the tool's builder, name the caller:

```java
.addAllowedCaller(Tool.AllowedCaller.CODE_EXECUTION_20260120)
```

On the request that follows, pass the container id taken from the earlier `response`:

```java
.container(response.container().get().id())
```